`UntitledMultiSelectEnumSchema` is the Model Context Protocol (MCP) elicitation schema, version 2026-07-28, for a form field where the user selects several values and the options carry no display titles. It requires `type: "array"` and `items` of the form `{ type: "string"; enum: string[] }`. `title`, `description`, `minItems`, `maxItems` and `default` are optional.

```json
{
  "type": "array",
  "minItems": 1,
  "maxItems": 2,
  "items": { "type": "string", "enum": ["Red", "Green", "Blue"] },
  "default": ["Red", "Green"]
}
```